Once you have pulled `anthropic_access` events from the Compliance API Activity Feed on Claude Platform, you may want to verify the events as well as read them. They come from Access Transparency, which records views of your data by people at Anthropic. Verification is its own step, apart from the feed, and it is done with the transparency log.